Priya runs events for a small nonprofit and keeps copying email text out of Outlook into Claude so it can help her plan. She has already connected her Microsoft account to Claude but hasn't used the link in a chat yet. The Microsoft 365 connector lets Claude reach that data directly, using the access her own account has. In a conversation, she selects **+** at the lower left of the message box, finds **Microsoft 365** under **Connectors** or **Plugins**, and turns it on. Then she asks a question that needs Microsoft 365 data, such as "Summarize email conversations about the product launch." She doesn't pick a tool herself, because Claude detects which tools the request needs and uses them. She can also ask for an action, such as sending an email or updating a file, which requires write actions to be available for her account.